Taking over the Caps Lock key is the reason Claude Desktop on Mac leaves dictation by shortcut switched off until the user opts in. Someone on macOS 14 or later who accepts that trade can check **Turn on shortcut** in the voice dictation prompt, then click "Continue." Doing so activates the optional voice shortcut of quick entry, the feature that reaches Claude from any app.